Fatima is reviewing streaming and fallback code in the official Anthropic SDK for C#. It looks fields up by string key even though typed properties exist, and she is about to call that sloppy.

REVIEW.md in anthropics/anthropic-sdk-csharp lists two such patterns as things not to report. The first is `JsonObject` reads and edits of wire events in `src/Anthropic/Helpers/Fallbacks`. They keep fields that the current version does not model.

The second is reading a field through `RawData`, `TryGetProperty` or another string key. It is allowed where the generated property would throw `AnthropicInvalidDataException` on an absent, malformed or unknown value, and the code must not throw, as in streaming, middleware or fallback code. Fatima confirms that the generated property would throw and that this code must not, then drops her comment.